**`videoResolution` in `ZoomMtg.init`**

`videoResolution` is the option that the HD Video Resolution guide in the partner-built Zoom plugin (Anthropic's knowledge-work-plugins repository) passes to `ZoomMtg.init` for HD in the Zoom Meeting SDK, set to `'720p'` or `'1080p'`. The guide pairs it with a responsive 16/9 container capped at 1280px wide. It then measures the container with `getBoundingClientRect()` and logs a warning that video will be downscaled if the width is under 1280 or the height is under 720.

```javascript
ZoomMtg.init({
  leaveUrl: 'https://your-site.com',
  disablePreview: false,
  videoResolution: '720p',  // or '1080p'
  success: () => {
    console.log('Init success');
  }
});
```

```html
<div id="zoom-container" style="width: 100%; max-width: 1280px; aspect-ratio: 16/9;">
  <!-- SDK renders here -->
</div>
```

```javascript
const container = document.getElementById('zoom-container');
const rect = container.getBoundingClientRect();

if (rect.width < 1280 || rect.height < 720) {
  console.warn('Container too small for 720p - video will be downscaled');
}
```